**My deserializer chokes on `amr` in Claude ID tokens: I typed it as a required string. What's its real shape?**

Model it as an optional array holding one value. In signing in with Claude, which is a Beta Service, `amr` reports how the person signed in to Claude:

```json
"amr": ["otp"]
```

The value `otp` stands for an emailed sign-in link, a sign-in code, or an organization invite link. The value `fed` stands for Google, Apple, Microsoft, or single sign-on. For any other method the claim is absent, and ID tokens returned by a refresh don't include it either, so a required field will fail on valid tokens.